Hannah handles IT for a hospice charity on a Claude Team plan. Each month she creates Claude accounts ahead of time for incoming staff, and she has been told that smoother sign-in would mean upgrading to Enterprise.

No upgrade is needed for this. Claude Team and Enterprise plans both have single sign-on (SSO), domain verification and just-in-time (JIT) provisioning. JIT provisioning addresses her monthly chore directly: an account is created the first time someone signs in, so it doesn't have to exist beforehand. A new fundraiser signing in on her first morning would get her account at that moment. Since all three capabilities are available on the plan the charity already has, Hannah can stay on Team as far as these sign-in and account-creation features are concerned.